Privilege conventions are one of the items that `/cold-start-interview` captures for in-house teams using the litigation-legal plugin in Anthropic's claude-for-legal repository. The skill records three things: how the team marks privileged material, its default posture on subjective calls (mark and flag), and its review mechanic, which can be inline, queue or both. These answers are reused by the plugin's `/privilege-log-review` skill, which applies the team's marking rules and review mechanic on every privilege-log pass.